An application with many users needs some way to tell which of them sent a message that turns up in a Safety Case, a potential policy violation flagged under the Enterprise Frontier Safeguards beta. Logs solve this only for requests made after logging starts, so it often pays to set them up early. The record that Anthropic recommends pairs your own user ID with the `id` (`msg_...`) of each Messages API response.